Latency ratings for Claude models are words rather than measurements, and they describe each model relative to the current lineup. Claude Haiku 5.5 is rated Fastest and Claude Sonnet 5.6 is rated Fast. Claude Opus 5.6 and Claude Fable 5.2 share the Moderate rating. The latency a request actually sees depends on three things: prompt length, output length and thinking effort.